"Cap every support agent at the same monthly amount" is the request Dana, an Owner of her retailer's Claude Enterprise organization, gets from the head of customer service. The agents are already collected in one group, so a group spend limit, a per-user monthly limit covering all members of the group, handles it.

In Organization settings > Usage, Dana does the following:

1. Opens the "By group/tier" tab.
2. Finds the support group, clicks the menu button to its right, and chooses "Edit limit."
3. Selects "Member limit" and enters an amount. The other option is "No member limit."
4. Clicks "Save."

The limit then covers everyone in the group, except agents who have an individual spend limit, which governs them instead. Primary Owners and custom roles with the Billing permission set to "Can manage" can make the same change.